# Worked example: isolating a display problem in Claude Code

A developer on Claude Code v2.1.341 sees drawing glitches in the terminal and wants to know which rendering code is responsible. She uses fullscreen rendering, a research preview that cuts flicker and holds memory flat in long conversations. Her shell enables it with `CLAUDE_CODE_NO_FLICKER=1`, which overrides the `tui` setting; `/tui fullscreen` is the in-session way to switch. She changes one variable per launch.

**Test 1: the renderer.** A rewritten terminal renderer is rolling out, and v2.1.326 or later can opt out of it.

```bash
export CLAUDE_CODE_NEW_RENDERER=0
claude
```

If the glitch disappears, the rewritten renderer is the suspect.

**Test 2: the painting code.** She opts back in and selects the earlier painting code inside the rewritten renderer. This switch needs v2.1.341 or later, and `1` would select the rewritten painting code.

```bash
export CLAUDE_CODE_NEW_RENDERER=1
export CLAUDE_CODE_NEW_PAINTER=0
claude
```

**Test 3: scrolling.** For a glitch that appears while scrolling the conversation in fullscreen rendering, she tries the earlier scrolling code, also available from v2.1.341. The value `1` uses the rewritten version.

```bash
export CLAUDE_CODE_NEW_VIRTUAL_LIST=0
claude
```

**A test that won't work.** She also considers `CLAUDE_CODE_NATIVE_CURSOR=0` to force the drawn block cursor. With `1`, that variable puts the terminal's own cursor at the input caret and follows the terminal's blink, shape, and focus settings. The value `0`, however, is read as unset, so it won't restore the drawn block in a session where the terminal's cursor is already on.